A museum's digital team uses Claude Sonnet 5.5 for two things. Overnight, it drafts exhibit essays in single requests. During opening hours, it answers visitors' questions on their phones while they stand in front of a painting. A curator suggests the strongest setting for both.

The setting in question is effort (`output_config.effort` on the Claude Messages API), which trades thoroughness for speed and cost. Claude Sonnet 5.5 accepts all five levels: `low`, `medium`, `high`, `xhigh` and `max`.

Essay drafting is neither agentic nor latency-sensitive, so it starts at `high`, which is also the default on the Claude API. The visitor chat is latency-sensitive, so its starting point is `medium` or `low`.

The curator's idea needs evidence first. On Claude Sonnet 5.5, `xhigh` and `max` belong only where evals, the team's own test cases, show a quality gain.